**`Unexpected role "system"` from a gateway upstream**

*Q: I thought `messages` only ever held user and assistant turns. Why is our upstream answering Claude Code with `Unexpected role "system"`?*

Claude Code places some reminder and attachment text in `messages` as mid-conversation entries with `role: "system"`. No beta header accompanies them. It does this for Claude Opus 4.8, for models released after it, and for model IDs it doesn't recognize. An upstream that refuses such entries responds with a `400` like the one you quoted, and Claude Code then retries without system messages. If your gateway alias actually maps to a model released before Claude Opus 4.8, put a `modelOverrides` entry in the settings you distribute, and the system messages stop for that alias.